An auditor's sample of Access Transparency events can be tested on its own against the beta transparency log. The check shows that every event in the file remains committed under the current signed checkpoint, while the Activity Feed goes unread and your state file stays as it was. The command is `axt-verify events FILE`, and it suits exports and re-exports equally. If no individual events matter and you want just the checkpoint and append-only steps, pick `axt-verify checkpoint`.